**No special path for timeout pauses in batches**

Batch-processing code doesn't need a separate branch for a Claude request that pauses at the default server timeout, because the ordinary Resumable Messages (beta) steps apply. The code also shouldn't assume that a stop will happen at that point, as a Message Batch request might keep running. Nor can the developer choose the limit: batch requests can't set `server_timeout_minutes`, known as `serverTimeoutMinutes` in Java and PHP and `ServerTimeoutMinutes` in C# and Go.